`BetaRefusalFallbackMiddleware` is the SDK middleware to turn to when Claude Models on Google Cloud (Anthropic managed) rejects the `fallbacks` request field. Remove the field from the request and let the middleware take over. The server-side version is in beta on this Anthropic-operated platform, and that beta includes the `"default"` form on Claude Sonnet 5.5. The `"default"` form uses the beta name `server-side-fallback-2026-07-01`.